A woman who sells handmade candles through Shopify spends her evenings answering chat messages from shoppers. She wants an AI assistant to help with support and sales questions, and she wonders whether it could also look up an order's current status in her store.

Shopify Customer Support by Chatway is a plugin listed in the Claude marketplace at claude.com/marketplace/plugins. Its listing describes it as a way to manage Shopify customer support, live chat and sales inquiries with AI, and the page has an "Add to Claude" button. One limit bears on her second question: the plugin works with Chatway conversations and has no direct access to live orders. It can help with the messages, but it does not read her live order data. More information is at https://chatway.app.